**Who secures what in a self-hosted Managed Agents sandbox**

Claude Managed Agents lets you run the sandbox, the place where an agent's tools execute, on your own infrastructure. A process called the worker claims work items from an environment's work queue, serves the sessions they belong to, and submits results. Self-hosting is in beta under the header `managed-agents-2026-04-01`. It is offered on the Claude API, Claude Platform on AWS, and Claude Models on Google Cloud (Anthropic managed). On the Google Cloud offering, you write the worker yourself, and it calls the Environments Work endpoints.

Security in this arrangement is shared. Anthropic secures the parts it runs in every environment, and there are three: the integrity of sessions and the work queue, isolation between tenants, and agent-context minimization. The rest moves to you when you self-host: hardening the image, controlling network egress, storing keys, isolating workloads, handling per-session credentials, setting tool permissions, retaining logs, and managing local copies of memory stores.

The image shows where the line falls. Anthropic neither inspects nor verifies what you build, so its quality and runtime hardening depend on your choices. The recommended practices include running as a non-root user, making the root filesystem read-only, and dropping Linux capabilities that the sandbox does not need.

Networking sits on your side of the line as well. Your VPC and firewall rules decide what the sandbox can reach. If they place no limit on egress, a compromised tool execution can connect to arbitrary external hosts, so outbound traffic should be restricted to the endpoints your tools require.